**Q: My MCP server is private. Is there a Claude plugin that can get Claude talking to it?**

Yes. MCP Tunnels is a plugin listed in the Claude marketplace, at claude.com/marketplace/plugins/mcp-tunnels, and it is built for this case. It connects Claude to a private MCP server, and the connection runs through an Anthropic MCP tunnel. The plugin's entry point is a command named `/create-docker-mcp-tunnel`, which carries out the Docker Compose quickstart for the tunnel from beginning to end. The marketplace listing for MCP Tunnels also offers a "View source" link to the plugin's source.